A product designer places a shape directly below a paragraph on a slide, gives both the same left position, and finds that the words start slightly to the right of the shape's edge. The cause is padding, the inner space between a text box's border and its text.

Anthropic's pptx skill, found in the anthropics/skills GitHub repository and written to guide Claude through PowerPoint work, lists forgetting this padding among its common mistakes. When aligning lines or shapes with text edges, it gives two fixes. The first is to remove the padding by setting this on the text box:

```
margin: 0
```

The second is to leave the padding in place and offset the shape to account for it. Either way, the designer's shape lines up with where the letters begin rather than with the box around them.